**Q: Matter types and confidentiality options in the regulatory-legal intake?**

When a matter is created with `/regulatory-legal:matter-workspace new <slug>`, the intake interview in claude-for-legal's regulatory-legal plugin asks for both. Seven matter types are listed for regulatory-legal: rulemaking, comment period, gap remediation, agency inquiry, enforcement response, standing topic and other. The skill also tells Claude to read the plugin's practice profile for typical categories. Confidentiality has three levels: standard, heightened and clean-team. The skill attaches a note to one of them, saying that heightened prompts extra care in cross-matter settings, where more than one client's or engagement's context is involved.